**Fields of a retrieved federation rule**

The Claude API's Get Federation Rule endpoint (`GET /v1/organizations/federation_rules/{federation_rule_id}`) returns a workload identity federation rule whose `type` is `"federation_rule"`. The object includes `id`, `name` and `description`; the issuer fields `issuer_id` and `issuer_name`; `match`, `target` and `attributes`; the token fields `oauth_scope` and `token_lifetime_seconds`; and the workspace fields `workspace_id`, `workspace_ids` and `applies_to_all_workspaces`. Reading it requires an `org:admin` OAuth access token, as Admin API keys are not accepted.